A workspace in `us-east-2` needs its AWS PrivateLink interface VPC endpoint in `us-east-2` as well, since the endpoint for Claude Platform on AWS is created in the workspace's region. When the setup asks which service to connect to, the hostname from the base URL (`aws-external-anthropic.{region}.api.aws`) is the wrong string to use. The endpoint service name for that region is `com.amazonaws.us-east-2.aws-external-anthropic`, following the pattern `com.amazonaws.{region}.aws-external-anthropic`.